**Choosing how to cut unwanted thinking**

Frequent reasoning on simple turns, which a long or intricate system prompt can bring on, has a model-dependent fix. For Claude Sonnet 5.6, try `low` effort first and add the prompt tested on that model if thinking should drop further. For Claude Fable 5.2, reduce the effort level rather than adding instructions, since Anthropic's tests found that telling it to answer directly left it thinking at `medium` effort and above. The prompt-based option says that thinking adds latency, suits problems needing multistep reasoning, and ends with "When in doubt, respond directly."